Anyone who has debugged a failed exchange in Workload Identity Federation already knows the checklist for this part of a Claude Platform MCP tunnel (research preview): audience, subject, lifetime, issuer and JWKS. The failure modes are identical when an OIDC JWT is exchanged through your federation rule for access to the Tunnels API. The piece making that exchange is the setup component, deployed as the Compose `setup` service or the Helm Job.